A ski resort generates daily snow reports with the Claude API. Its engineer wrote a tuning script that quits when the test score gains less than half a point. Unchanged reruns of the same test set differ by about three points, so the script reacts to random wobble and its stopping decisions say nothing about progress.

In the `/claude-api hillclimb` workflow, which improves an app round by round against a fixed eval, that quitting threshold is called delta, and it comes from a measurement. The noise floor, meaning how much the score moves when nothing has changed, is measured before the loop starts. Delta is then set above that floor, because a threshold finer than the eval can resolve never fires honestly. With roughly three points of noise, the snow-report loop needs a delta larger than three points.